"Claude can reach our ticketing system now," the manager announced, yet when Aiko, a support agent, asked Claude about her open tickets, it had no access to them.

Her company is on a Claude Team plan, and an Owner added the ticketing system as a custom connector, a link from Claude to a remote MCP (Model Context Protocol) server. On Team and Enterprise plans, adding the connector to the organization is the first step, and members then connect to it individually. Aiko goes to the connectors page and finds the connector that her Owner added, which usually has a "Custom" label. She clicks "Connect" to authenticate, and she can then start using it with Claude.